**Inherited a database URL with several hosts and a long query string. What do I clean up?**

*I took over a self-hosted Claude Managed Agents deployment and have to upgrade it. The URL looks messy and I'd rather not guess.*

Two structural rules decide whether the server starts, whichever release you're upgrading from.

Count the ports first. The string needs either one port in total or one port per host, so four hosts can have one port or four, but not two or three.

Then compare the query, meaning everything after the `?`, with the rest of the URL. It can't give a different user, password, host, port, or database. Where the two disagree, the query's value is the one to keep, and you delete the other.